The `leave-tracker` skill in Anthropic's employment-legal plugin recommends a weekly run and suggests setting a Monday-morning reminder to invoke it:

```
/employment-legal:leave-tracker
```

It also states a limit: Claude Code agents do not self-schedule. An attorney who wants the leave check to run automatically needs a separate integration for that, and the skill gives a calendar reminder or a cron job as examples.